Mismatched organization IDs usually mean that a key in your sandbox code belongs to someone else. For `limited` sandboxes in Claude Managed Agents (beta), a mismatch is excused only when the key's owner is on your trusted organizations list, and even then a Claude Code routine token stays classified as another organization's key. The ID to compare against is the one shown in the Claude Console's Organization settings for the organization running the session, which is called the session's organization.